Local and remote session transcripts from Anthropic's Compliance API each have gaps. A local transcript, from a session on a user's machine, shows what Claude was asked to do and what it returned, not what occurred on the device. A remote transcript, from a session in the cloud, does not include every message Claude received, and some of its `user` messages may not be from a person. Thinking blocks appear in neither.